BAA stands for Business Associate Agreement, and having one with Anthropic leaves the protected health information (PHI) rule for Enterprise Frontier Safeguards (EFS, in beta) unchanged. On Claude Platform, Claude Platform on AWS, and Claude Models on Google Cloud (Anthropic managed), only organizations that don't process PHI gain EFS access by accepting the terms. A company with a BAA also finds that EFS is not currently available on Amazon Bedrock or on Claude Models on Google Cloud (Google managed).